To let code execution call one of your tools through the Claude API in Java, mark the `Tool` with `.addAllowedCaller(Tool.AllowedCaller.CODE_EXECUTION_20260120)`. After a response arrives, the follow-up request carries its container id forward:

```java
.container(response.container().get().id())
```

This feature is programmatic tool calling. In the Java SDK it also relies on `CodeExecutionTool20260120` and `ContentBlockParam`, and it runs on the non-beta `client.messages()` path.